A technical writer, Yuki, carefully revises the markdown file in `.claude/agents/` that defines her team's `doc-reviewer` agent. The file is valid, yet the company's Python Claude Agent SDK app keeps behaving as though her version doesn't exist. A developer finds this in the `query()` options:

```python
agents={
    "doc-reviewer": AgentDefinition(
        description="Reviews documentation for clarity",
        prompt="You are a documentation reviewer.",
        tools=["Read", "Grep"],
    )
},
```

The Agent SDK lets subagents, separate agent instances for focused subtasks, be defined programmatically through the `agents` parameter or as markdown files on the filesystem. When both use the same name, the programmatic agent passed to `query()` overrides the filesystem one, which makes Yuki's definition seem not to load.

The team can move her changes into the `AgentDefinition`, which follows the programmatic approach recommended for SDK applications. It can instead end the clash by removing the programmatic entry or renaming one of the two agents.